A technical lead with a tiny team is estimating how much work it would take to swap the model inside an existing product. Her fear is weeks spent rewriting instructions before the results become usable, and she looks for an account from someone who has done it.

Andy Waters, CTO of Pulpit AI, gave one in Anthropic's case study. Pulpit AI turns sermons into content and moved from a different LLM (large language model) to Claude Sonnet. Waters said: "Integrating Claude into our platform was quick, required minimal prompt engineering and had high-quality outputs." Prompt engineering means crafting the instructions given to a model.

The case study calls the process smooth and efficient but gives no number of days or weeks, so the lead can treat it as one CTO's qualitative report.